**Where anthropic-sdk-java sends the message format**

Support for structured outputs reached Anthropic's Java SDK in two steps. The beta came first, with 2.11.0 on 2025-11-14. Then 2.12.0, dated 2026-01-29, brought Structured Outputs support for the Messages API and moved the message format out of `output_format`. The field that took over, newly added to the message create params in that release, was `output_config`.